**Q: The `origin` type in the TypeScript Agent SDK lists seven kinds. I assume my app can stamp any of them on the messages it sends?**

A: Only two are yours to set. `SDKMessageOrigin` describes where a user-role message came from, and an application can set these values as `origin` on a message it sends:

```typescript
{ kind: "human" }                                              // what the user typed
{ kind: "task-notification", subkind: "scheduled-trigger" }    // a scheduled run you declare
```

Declaring a scheduled run with that `subkind` requires TypeScript Agent SDK v0.3.280 or later. Leave the other kinds, such as `peer`, `channel` and `coordinator`, to Claude Code and Anthropic servers. If your application sets one of them anyway, Claude reads the message as the user's by default.